**The /gateway web portal: Account and Sessions pages (Claude for Government)**

The web portal holds a Claude for Government user's account pages. Reach it in a browser by opening the agency's Claude for Government address followed by `/gateway` and signing in. The Account page shows who the user is and what access they have. The Sessions page lists every place the user is signed in, and selecting Sign out on a row ends that session.